An on-call engineer at a car-buying website opens her laptop to a production warning and spends the first stretch of the incident just working out whose code broke. She wonders whether that groundwork could be finished before she sits down.

Anthropic's customer case study on Carvana, the large North American online car retailer, describes exactly that arrangement. A production alert at Carvana used to wait for an engineer. Now Claude Tag, Anthropic's product that puts Claude inside Slack channels, can begin investigating as soon as the alert reaches Slack. It identifies the team that owns the affected code and posts a root-cause analysis, meaning an explanation of the underlying fault, in that team's preferred format. According to the case study, all of this happens before an engineer begins working through the issue manually.